**Q: I came across something called clean-data-xls in Anthropic's finance repo. What is it for?**

It is a skill, meaning a file of instructions for Claude, in the financial-analysis vertical plugin of Anthropic's GitHub repository anthropics/financial-services. Its job is tidying messy spreadsheet data. The skill's description lists six kinds of cleanup: trimming whitespace, fixing inconsistent casing, converting numbers that were stored as text, standardizing dates, removing duplicates and flagging mixed-type columns, which are columns holding more than one kind of value. It works on the active sheet or on a range that the user specifies. The file sits at `plugins/vertical-plugins/financial-analysis/skills/clean-data-xls/SKILL.md`.